"Wix: AI website builder & custom domains" is the name under which the Wix plugin appears in the Claude marketplace. It lets a person build a whole website and buy a domain without leaving the chat. According to the Wix listing, the person asks Wix for the website they want, including all the functionality they need, and a complete, business-ready site is generated for them in minutes.